**`sendCommandOnMainThread` in the Zoom plugin's Linux example**

`sendCommandOnMainThread` is the callback passed to `g_idle_add()` in the partner-built Zoom plugin's Linux command channel example, in Anthropic's knowledge-work-plugins repository. It runs on the GLib main thread, where Zoom Video SDK calls are safe. It gets the command channel, broadcasts the stored command, deletes the context, and returns `G_SOURCE_REMOVE` so it does not repeat.

```cpp
static gboolean sendCommandOnMainThread(gpointer data) {
    auto* ctx = static_cast<SendCmdContext*>(data);
    IZoomVideoSDKCmdChannel* ch = ctx->sdk->getCmdChannel();
    if (ch) {
        ZoomVideoSDKErrors err = ch->sendCommand(nullptr, ctx->cmd.c_str());
        if (err != ZoomVideoSDKErrors_Success) {
            printf("[CMD] Send failed: %d\n", err);
        }
    }
    delete ctx;
    return G_SOURCE_REMOVE;  // One-shot — do not repeat
}
```